Shop Pay, Shopify's wallet, isn't listed in the connectors directory. It is built into Claude Duet, so the connection is made inside Claude Duet, starting from the avatar and the option to connect payments. Claude Duet is a research preview for Pro and Max plans in the US, and Shop Pay isn't available in Claude, Cowork, or Claude Code for now.